An internal staging site that identifies visitors by a certificate on their laptop stopped loading inside Claude Desktop. Yusuf, the device administrator, got the report from a web developer who used to open the site in the preview pane.

This came from a breaking change in Claude Desktop v5.11492.0 (2026-11-12). The built-in browser and the preview panes began sending a client certificate, the certificate a device presents to prove its identity, only to sites that device management lists in `builtinBrowserClientCertificateHosts`. A site that requires one stops loading there until it is listed.

Yusuf adds the staging site to `builtinBrowserClientCertificateHosts` through device management. If his network sat behind a proxy that asks for a client certificate on every site, the value to use would be `*`.